An install command tucked into a notebook cell needs updating along with the code that calls the Claude API when a project goes from `anthropic` Python SDK 0.x to 1.x. Both live as strings inside a JSON document, so each change is written into the cell's source string, `%pip install` lines included, without breaking the JSON around it. This handling applies to any Jupyter `.ipynb` file within the upgrade's scope.